A communications officer pastes the same formatting rules into Claude Desktop before every press release. He would rather save them once as something of his own that Claude can reuse.

A skill fits, and Claude for Government lets members create or upload their own skills while **Let members create skills** is on, which is the default. In Claude Desktop he uses **Create a plugin** or **Upload plugin**. The labels mention plugins, but while the separate switch **Let members add their own plugins** is off, those two options add only skills. The setting applies to Claude Desktop 1.25927.0 or later and to Claude for Microsoft 365. Tenant administrators and organization owners find it under **Integrations** on the admin portal's **Config** page. If they turn it off later, skills that members already made keep working.